**One refused reference repository and a session that would not start**

Svetlana's team runs Claude Code sessions on its own machines using self-hosted runners. Alongside the main project, their sessions include a read-only repository of shared style guides. When access to that repository lapsed, the git host turned the runner away and whole sessions failed to start, so she removed the repository by hand to get people working again.

Claude Code 2.1.274 (September 17, 2026) made that workaround unnecessary. Self-hosted runners began skipping a read-only repository that the git host refuses at the access check, where previously the refusal failed the session start.

Two conditions define the case: the repository is read-only, and the refusal happens at the access check. On 2.1.274 or later, Svetlana's sessions start without the style guides, so she still has to restore access if the work depends on them.